**Q: MCP TypeScript SDK. How do I stop my server from handing out session IDs?**

Set the `sessionIdGenerator` option to `undefined`:

```typescript
sessionIdGenerator: undefined
```

That setting is the stateless mode of the Model Context Protocol TypeScript SDK, as cited in SEP-2567 (Sessionless MCP via Explicit State Handles, created 2026-03-11). With it, the server generates no session ID. If your tools kept data per session, such as a shopping cart, the SEP's replacement is an explicit state handle, meaning an identifier that the server mints and the model passes to later calls. For example, a `create_basket()` tool returns a `basket_id`, and `add_item(basket_id, ...)` takes it as a parameter.